**Reference: The 20 Tools of the Macaly Cloud Plugin**

Macaly Cloud is a plugin in the Claude marketplace for building and publishing websites and web apps, storing data and adding user accounts directly from Claude. Its listing names 20 tools. They are sorted below into three groups by what their names refer to.

*Apps and deployment (7 tools)*

- `create_app`
- `duplicate_app`
- `preview_app`
- `publish_app`
- `connect_domain`
- `get_deployment`
- `get_logs`

*Files and media (7 tools)*

- `list_files`
- `read_file`
- `write_file`
- `edit_file`
- `upload_file`
- `delete_file`
- `list_media`

*Other tools (6 tools)*

- `get_project`
- `list_projects`
- `list_teams`
- `get_messages`
- `run_project_command`
- `skill_info`

Some patterns in the naming help with recall. Four tools end in `_app`, and their verbs are create, duplicate, preview and publish. Five end in `_file`, with the verbs read, write, edit, upload and delete. Four begin with `list_` and cover files, media, projects and teams, while another four begin with `get_` and cover the deployment, logs, project and messages. Those four families account for 17 of the 20 tools. The three names that fit none of them are `connect_domain`, `run_project_command` and `skill_info`.